Every account in your product should have a second route in, separate from the Claude button. The reason is that access can disappear after registration: certain members of Claude Enterprise organizations are unable to sign in with Claude, whether or not they created their account with you by that method. Build the alternative login for all accounts when you adopt Sign in with Claude, which is currently in beta.